A hearing inside 14 days moves a matter to daily docket checks. So does a `trial` posture, a late-`discovery` posture, or a `risk: critical` marking. For most matters, once a week is the suggested frequency. This two-speed schedule is what Anthropic's anthropics/claude-for-legal repository recommends to teams deploying its Claude Managed Agent template for monitoring court dockets, `docket-watcher`.